# Questions and answers: working in a monorepo with Claude Code

**I started `claude` at the repository root. Do I need `/add-dir packages/app` to edit those files?**
No. A subdirectory of the working directory is already accessible. For such a path, `/add-dir` loads just its skills, commands, and agents, after verifying that its real location, with symlinks followed, is inside the working directory.

**`/add-dir` said the folder "couldn't be resolved to a real location". Did I lose access?**
Access is unchanged. Claude Code couldn't work out where the directory really is, so it skipped the folder's `.claude/` content. Verify that the path is a real directory inside the working directory and run the command again.

**Why does `/ultrareview` refuse inside my session?**
If it prints `Ultrareview did not start: "<folder>" is not trusted, and this session started without asking whether you trust it`, you need a new session. Launch `claude` in that folder without `IS_DEMO` set, accept the workspace trust dialog, and run the command there. `/code-review ultra` can stop with the same message and has the same fix.

**How do I run a review from a script, where nobody can accept a dialog?**
Add `--trust-workspace` to `claude ultrareview`. The trust lasts for that run only. Because git and Claude Code can then run programs named in the folder's git configuration and project settings, use it only on code you trust, and review an untrusted pull request from a branch you trust.

**Where does the PR number go?**
Ahead of the flag, as does a base branch:

```bash
claude ultrareview 1234 --trust-workspace
```

A number or `false` placed after the flag produces ``Ultrareview did not start: `--trust-workspace` takes no value`` and exit code 1. If you don't trust the folder, drop the flag completely.